**What a connection hands you, and for how long**

Linking a customer through Linked billing (Claude Platform, beta) produces a connection, and with it a credential that can bill that customer alone and lasts no more than 1 hour. This is the customer's access token. To keep getting fresh ones without going back to the customer each time, your app needs a second kind of credential, the refresh token.